A nephrology researcher is designing a microbe-based treatment study and fears it will collapse if the team cannot pin down the harmful compounds. She needs a design that survives that uncertainty.

Anthropic's bio-research plugin includes, in its risk assessment skill, an example of a bacterial therapy for chronic kidney disease facing this exact risk: whether the key uremic toxins can be determined. Three mitigations were applied. The first was to focus on the known lead toxins, IS and PCS, rather than discovering new ones. The second added a parallel track that tests multiple toxin candidates. The third designed the study so that learning the toxin's identity is itself the outcome, which gives the project multiple success paths.

Following that pattern, the researcher would anchor her study on known leads, run several candidates side by side, and count identification of the toxin as a result.